List Federation Rule Workspaces, a Claude API endpoint that shows where a federation rule is enabled, does not paginate. All workspace enablements arrive in a single response. The endpoint accepts the `limit` and `page` query parameters, but neither one changes the result, and the `next_page` field in the response is always `null`. One request is therefore enough to collect the rule's explicit per-workspace enablements.